A reviewer who sees `claude-opus-4-8` in a production config might ask for a date to be added so that the model version is locked. No date is needed. Claude Opus 4.8 came after the Claude 4.6 generation began, and for those releases the ID without a date already refers to one fixed snapshot, so it is not a moving target. That string is the release's canonical model ID, and sending it in a Claude API request pins the model.